**Q: We're trying to work out how many tokens a long Managed Agents session has gone through, and how much prompt caching was involved. Which numbers should we read?**

Four optional fields of `BetaManagedAgentsSessionUsageSnapshot`, the point-in-time record of a session's cumulative usage in the beta Claude Managed Agents API, cover tokens:

- `input_tokens` is the total input tokens consumed across all turns.
- `output_tokens` is the total output tokens generated across all turns.
- `cache_read_input_tokens` is the total tokens read from prompt cache.
- `cache_creation` gives the tokens used to create prompt cache entries, broken down by cache TTL.

The first three are numbers in `int64` format, while `cache_creation` has the type `BetaManagedAgentsCacheCreationUsage`.